A developer who wants an example of generating JWTs in Node.js for the Zoom Video SDK UI Toolkit can look at `videosdk-auth-endpoint-sample` on GitHub. For Hooks and TypeScript in React, the repository is `videosdk-zoom-ui-toolkit-react-sample`; for Vue's Composition API, `videosdk-zoom-ui-toolkit-vuejs-sample`; for Angular Services and Guards, `videosdk-zoom-ui-toolkit-angular-sample`; and for vanilla JS, `videosdk-zoom-ui-toolkit-javascript-sample`. The ui-toolkit skill of the partner-built Zoom plugin identifies all five as official repositories, hosted in Zoom's GitHub account.